# Comparison: Two Configuration Structs in the Zoom Video SDK Linux Example

The session-join example in the partner-built Zoom plugin (anthropics/knowledge-work-plugins) configures its Linux bot through two structures. Its `main.cpp` proceeds in seven steps: create the object with `CreateZoomVideoSDKObj()`, initialize, register a delegate with `addListener(delegate)`, fill in the session context, join, run the GLib main loop, and clean up. The first structure serves step 2; the second is filled at step 4 and used at step 5.

| | `ZoomVideoSDKInitParams` | `ZoomVideoSDKSessionContext` |
|---|---|---|
| Passed to | `initialize(init_params)` | `joinSession(session_context)` |
| Connection details | `domain = "https://zoom.us"` | `sessionName`, `sessionPassword`, `userName`, `token` (the JWT) |
| Logging | `enableLog = true`, `logFilePrefix = "bot"` | none set |
| Other values | `enableIndirectRawdata = false` | `sessionIdleTimeoutMins = 40`, `autoLoadMutliStream = true` |

Memory modes for raw data belong to the init parameters. All three of `videoRawDataMemoryMode`, `shareRawDataMemoryMode` and `audioRawDataMemoryMode` take the value `ZoomVideoSDKRawDataMemoryModeHeap`.

Media choices for the session belong to the context. As a headless bot, the example keeps local video off with `videoOption.localVideoOn = false`, connects audio with `audioOption.connect = true`, and stays unmuted with `audioOption.mute = false`. For headless Linux it also shows `session_context.virtualAudioSpeaker = new VirtualSpeaker();`, left commented out. That line should be enabled only after a `VirtualSpeaker` class has been implemented.

When copying the context fields, keep the spelling of `autoLoadMutliStream` exactly as written, with "Mutli".